The quick probes in the Zoom plugin's OAuth 5-Minute Preflight Runbook are three checks on a Zoom OAuth setup. First, the token endpoint returns JSON containing `access_token`. Second, a call to `/v2/users/me` succeeds with the bearer token. Third, the redirect callback receives a `code` and a valid `state`. The runbook, from the partner-built Zoom plugin for Claude, gives this command for the second probe:

```bash
curl -X GET "https://api.zoom.us/v2/users/me" \
  -H "Authorization: Bearer $ZOOM_ACCESS_TOKEN"
```